The first lines of an agent's reply sometimes go missing in a bookshop chain's staff tool. Its PHP code posts the clerk's request about a reading-group list and only afterwards starts listening for the answer.

That order is backwards for Claude Managed Agents. A session's server-sent event stream delivers only events that occur after it opens, so anything earlier is not seen there. In the PHP SDK (`beta` namespace), a turn has four steps: open, send, loop, close.

```php
$streamingClient = new GuzzleHttp\Client(['stream' => true]);
$stream = $client->beta->sessions->events->streamStream(
    $session->id,
    requestOptions: ['transporter' => $streamingClient],
);
$client->beta->sessions->events->send(
    $session->id,
    events: [[
        'type' => 'user.message',
        'content' => [['type' => 'text', 'text' => 'Draft a reading-group list']],
    ]],
);
foreach ($stream as $event) {
    if ($event->type === 'session.status_idle' && $event->stopReason->type !== 'requires_action') {
        break;
    }
    if ($event->type === 'session.status_terminated') {
        break;
    }
}
$stream->close();
```

The streaming Guzzle client is required for `streamStream()`, since PHP's default buffered client never returns on this stream.